# Exercises: object names on an older self-hosted Claude Managed Agents cluster

The cluster in these exercises runs self-hosted Claude Managed Agents on Kubernetes. It was first installed at 0.15.0 or earlier, and its server values file sets `earlierNames: true`, which retains the object names from that time.

**1. A documented command refers to the Secret `cma-server-keys`. What do you type?**
Type `cma-onprem-server`. This Secret holds the server API key and the encryption key. Replacing only the prefix would give the wrong name here.

**2. Which Secrets hold the database password and the inference provider's credential?**
The password is in `cma-onprem-db`, documented as `cma-server-db`. The credential is in `cma-onprem-upstream`, documented as `cma-server-upstream`.

**3. What is the Job for an environment named `research`?**
It's `cma-onprem-environment-research`, following the pattern `cma-onprem-environment-<name>` in place of `cma-server-environment-<name>`.

**4. What stands in for the migration Job `cma-server-migrate` and for the Deployment `cma-server`?**
The Job is `cma-onprem-migrate`. The server's Deployment and its Service are both `cma-onprem`.

**5. Should the namespace `cma-server` or the image `cma-server-image` be renamed in commands?**
No. The setting leaves both as they are.

**6. `helm upgrade` fails for a sandbox values file that sets `egress.mode: gateway` and names no Services. What's the fix?**
Name the server's two Services in that file:

```yaml
egress:
  gateway:
    serverService: cma-onprem
    serverEgressService: cma-onprem-egress
```

A cluster with `earlierNames: false` would use `cma-server` and `cma-server-egress`.